Claude Opus 5.5 does not carry every part of a page into the materials it adapts. In Claude Academy's plate tectonics example for Claude Cowork, it omitted the textbook's "Careers in Geology" box from all versions because the box was not part of the standard the teacher had named. It also left a small inset map out of the simplified diagram it redrew for slide 4, since the map didn't reproduce clearly enough to include.